A `null` project in a Usage and Cost Analytics API report by project and project tag (beta, Claude Enterprise) marks cost that is listed under no project. Two examples of what lands there are part of each claude.ai Research run's cost and most usage from before reporting by project was available to your organization. Plan for this cost before you charge spend back to departments from these reports.